A developer leaves a Claude Code cloud session working on a feature branch for several days while teammates keep merging work. A reviewer also pushes small fixes to his pull request. To stay current, he kept a browser tab on the repository and compared commits by eye.

The session itself now reports this. Claude Code 2.1.348, released December 15, 2026, improved Remote Control and cloud sessions on desktop and web to show two things:

- how far the branch is behind its base, the branch it will merge into
- when its pull request has new commits to pull

He can check the session on desktop or web before giving Claude the next task. If it shows the branch behind, or new commits on the pull request, he can ask Claude to bring those in first.